**Q: I go through the changes after Claude finishes anyway, so approving each file edit in Claude Code feels like doing the review twice. Is there a middle ground where it just makes the edits?**

That workflow is what the Accept edits permission mode in Claude Code is for. With it on, three kinds of action go ahead without a prompt: reads, file edits, and common file system bash commands. Despite the name, it covers more than edits alone.

The mode is intended for iterating on code that you review after the fact, so Claude can work through a round of changes and you inspect the result when it's done. Press shift-tab to cycle to Accept edits, and confirm it in the status bar at the bottom.